To keep the infrastructure list short, an engineer building a contract-drafting assistant wants one encryption key for everything. He already has a key for the Google Cloud Storage bucket that will hold the workspace's data, and he plans to attach that key to the Claude workspace as well, swapping it later if needed.

Neither part of that plan works well on Claude Platform. The bucket belongs to customer-owned storage, the Enterprise Frontier Safeguards (EFS, beta) option that keeps a workspace's Sealed Safety Data in your own cloud account. A key attached to the workspace is a customer-managed key, and attaching one is permanent. It should also be a different key from the bucket's own key.

He needs two keys: the bucket keeps its own, and a separate one is attached to the workspace as the customer-managed key.